**Need Claude's tool inputs held to a JSON Schema. Feature name?**

The feature is called strict tool use. It is the Claude Platform feature that enforces JSON Schema compliance on Claude's tool inputs, meaning the arguments that Claude supplies when it calls one of your tools. Suppose you have a `calculate_sum` tool whose schema describes two numeric arguments. Strict tool use is what enforces that schema on the input Claude produces for the call.

Don't confuse it with the SDK tool runner, which is in beta on every model. The tool runner is an SDK helper that runs tools when Claude calls them, manages conversation state, and provides type safety and validation. Strict tool use is the name to look for when the requirement is schema compliance of the inputs.